A security engineer auditing an open-source project assumes that a green status beside a pull request can't be faked, since nobody can click a button to turn it green. He is half right.

On GitHub, people cannot create or edit check runs; only apps can. The CI README for Anthropic's pr-review-crew quickstart points out the gap: all workflows in a repository run as one and the same GitHub Actions app. Anyone able to push a branch can therefore add a workflow that sets `review-crew / people`, the crew's check for how many people have approved, on any pull request. A fork's workflow runs can also set it on the fork's own commits. When auditing, he should treat a check whose source is GitHub Actions as settable by everyone with push access, and look at whether the repository uses the quickstart's hard gate, `gate.yml`.